Which of two colleagues should set up the encryption key for a laundromat chain's help bot? One administers the Claude Console but can't create keys in AWS. The other creates AWS keys daily but isn't a Console admin.

Neither is ready yet. Setting up a customer-managed encryption key (CMEK) on Claude Platform on AWS calls for access on both sides:

- The **Admin** role in the Claude Console.
- `aws-external-anthropic:AssumeConsole` on the IAM principal (the AWS identity) used to sign in.
- `kms:CreateKey` and `kms:PutKeyPolicy`, for creating AWS KMS keys and setting key policies, in the AWS account that hosts the organization.

The first colleague lacks the two KMS permissions, and the second lacks the Admin role. Whoever takes the job also needs further IAM permissions for adding, viewing and attaching the key, such as `aws-external-anthropic:RegisterKey` for adding it.